**`agent`, `environment_id` and `vault_ids` in a deployment file**

These three fields connect a Claude Managed Agents deployment to other resources in files synced by the Anthropic CLI's `ant apply` (2.18.0 or later). `agent` and `environment_id` take paths relative to the deployment file, and the CLI fills in the IDs. `vault_ids` accepts only `vlt_...` IDs, never paths. Apply the vault first, then copy its ID from `claude-lock.json`, the file where `ant apply` records each resource's ID.

```yaml
# part of the frontmatter of deployments/nightly.md
agent: ../agents/summarizer.md
environment_id: ../environments/cloud.yaml
vault_ids: [vlt_...]   # ID copied from claude-lock.json
```